A front-end contractor maintains a career coaching site written in React. The client wants video sessions with a custom look, and she asks whether a supported library exists before she writes her own wrappers.

One does: `@zoom/videosdk-react` is the official React library for the Zoom Video SDK for Web, the JavaScript SDK for custom browser video sessions. The partner-built Zoom plugin in `anthropics/knowledge-work-plugins` covers it in its video-sdk/web skill, in the React Hooks example at `examples/react-hooks.md`. According to the skill, the library provides the hooks `useSession`, `useSessionUsers`, `useVideoState` and `useAudioState`, along with pre-built components.

Her next client's site might use a different framework. The same skill covers Next.js and Vue/Nuxt integration patterns in a second file, `examples/framework-integrations.md`. Its table of official samples also lists the React SDK repository as `videosdk-react` under github.com/zoom.